**How should I structure my Claude Managed Agents code so the agent isn't recreated whenever my app runs?**

Separate setup from runtime. In Managed Agents (beta), the agent is the persisted config and a session is one run that references it, so the two calls belong in different places.

Setup holds `agents.create()`. Put it in a setup script, or inside a guarded block (in Python, `if agent_id is None:`) so that it runs only when no ID exists yet. Persist the returned ID in a config file, an environment variable or a secrets manager.

Runtime is short: every run loads the saved ID and calls `sessions.create()`. Keep `agents.create()` away from the top of the hot path. Another valid setup route is defining the agent in a version-controlled file and syncing it with the `ant apply` CLI command.